**Q: I'm new to this. When the coding agent explains a step in "Ship Your First Managed Agent", will it use the real product terms or its own paraphrases?**

It is instructed to use the real ones. The workshop's `AGENTS.md`, the notes file for the coding agent in Anthropic's anthropics/cwc-workshops repository, says to use the Claude Managed Agents platform's exact names when explaining things. It lists ten of them: agents, environments, sessions, events, skills, custom tools, multiagent, threads, memory stores and session outputs.

These explanations come up after every part, because the coding agent is also told to summarise its work in three short bullets, one of which names the Managed Agents concept that the part uses.